**How do I check that Claude keeps giving similar support tickets the same label month after month?**

The metric you want is classification consistency, which assesses how consistently Claude classifies similar tickets over time. It is one of the standard criteria for LLM-based support ticket routing, and it is crucial for keeping the routing reliable. To measure it, assemble a set of standardized inputs and run the model against that set periodically. The target is a consistency rate of 95 percent or higher. Note the periodic part: this criterion is about behavior over time, so the standardized inputs get tested repeatedly and not just once before launch.